Leo, a product manager, is assembling a retrospective slide about his team's 2024 work on a booking assistant. His draft puts a single date on two milestones: the day Claude could call the team's own functions, and the day the newer model arrived. A colleague suspects he has merged two things.

The colleague is right. The capability Leo means is tool use, in which Claude asks an application to run a tool and return the result. According to the evaluation data in the Claude Cookbook guide "Retrieval augmented generation" (July 2, 2024), these were separate events. Tool use became available on May 30, 2024. Claude 3.5 Sonnet became generally available on June 20, 2024.

Leo's timeline needs two entries, with tool use at the end of May first and Claude 3.5 Sonnet three weeks later.